Linked billing is the Claude Platform feature that lets customers pay for the Claude usage in a developer's product. It is separate from Sign in with Claude, the beta feature for logging in with a Claude account. When a user approves a Sign in with Claude request, the app does not gain the ability to bill that user, and it does not gain the ability to use Claude on that user's behalf.